# Five mistaken beliefs about MCP tools in self-hosted Claude Managed Agents

**"An unreachable MCP server stops the session."** The session proceeds, and that server's tools are simply absent. Repair the connection or authentication failure first. If the MCP server lives inside your network, verify that your Managed Agents server is allowed to reach a private address.

**"Restoring the tools always takes a new session."** Often a message is enough. Most failed MCP connections are retried on each turn, so sending the existing session a message after the repair triggers another attempt.

**"Enough messages will bring any connection back."** Some failures are never retried. If the tools remain missing after the repair and a message, start a new session. When the failure was a `401` error, the new session needs a vault that holds the MCP server's credential.

**"An agent can call MCP tools indefinitely in one turn."** The primary thread can produce 500 tool-calling replies in a row with no answer from a client or a worker (the process that runs tools such as `bash`) between them. At that point the turn ends with `tool_use_limit_reached_error`. An agent that uses only MCP tools fits this pattern, and the limit can't be changed.

**"Continuing automatically after that error is harmless."** A `user.message` does continue the session. A client that sends it automatically should also set a session budget, because the session's spending is otherwise unlimited.